Before her team works through the Claude Agent SDK recipes, a startup's finance lead wants to see what a finished report from an agent can look like. Anthropic's claude-cookbooks repository has one: the sample Q2 2024 Financial Forecast from the Chief of Staff agent example, a Markdown document about the made-up company TechStart Inc.

It opens with an executive summary, then gives current cash, runway (the months until cash runs out) and revenue metrics. A monthly cash flow forecast table covers April to June 2024, followed by key financial ratios. Later parts address the impact of strategic initiatives, a Series B fundraising timeline, and risks with mitigation strategies. Recommendations are split into immediate and medium-term actions, and an overall financial health score, 8.5/10 in the sample data, comes after them. She can read it in `claude_agent_sdk/chief_of_staff_agent/output_reports/Q2_2024_Financial_Forecast.md`.